`/legal-clinic:build-guide` is the slash command for the `build-guide` skill, part of the legal-clinic plugin for law school clinics in Anthropic's claude-for-legal repository. It interviews a supervising attorney and saves the answers as a practice-area guide at this path:

```
~/.claude/plugins/config/claude-for-legal/legal-clinic/guides/<practice-area>.md
```

If the `guides/` directory is missing, the skill creates it. The skill counts this file as its output. Talking with the supervisor is the interview, while the guide on disk is the artifact that the work produces.